Keeping a secret out of a saved plan depends on how its variable is declared. Terraform writes every variable's value into a saved plan unless the variable is ephemeral. So if a variable supplies a write-only argument of the Anthropic Terraform provider, such as `headers_wo` on `anthropic_beta_telemetry_destination` or any other argument whose name ends in `_wo`, give it `ephemeral = true`:

```hcl
variable "telemetry_headers" {
  ephemeral = true
}
```